The Claude bash tool costs more than the fixed input tokens of its tool definition. On the Claude API, it also consumes tokens through three kinds of content: command output on stdout and stderr, error messages, and large file contents. The definition overhead is 325 tokens on Claude 4.7 and later models and Claude Mythos Preview and 244 tokens on Claude 4.6 and earlier models, and these three sources come on top of it.